**Tree size in our Access Transparency checkpoint is unchanged since the last run. Nothing to verify, then?**

One thing remains: the root hashes must match. A checkpoint commits to every log entry through a Merkle root hash, so an equal size with a different root is a failure.

Proving that the transparency log (in beta, read through the Compliance API) is append-only has three branches, chosen by comparing the new tree size with the one you saved:

- **Smaller:** fail.
- **Equal:** require identical root hashes.
- **Larger:** verify the RFC 9162 consistency proof from your saved size and root hash to the new size and root hash.

Check the new checkpoint's origin line and signatures before making this comparison.